**Q: What do I add to my Python request so Claude can call my database tool from code?**

Programmatic tool calling on the Claude API takes two additions. Include the code execution tool at version `code_execution_20260120` or later, and put `allowed_callers` on your own tool. That field is what makes the tool callable from within code execution.

```python
client = anthropic.Anthropic()

response = client.messages.create(
    model="claude-opus-5-6",
    max_tokens=4096,
    messages=[{"role": "user", "content": "Which sales region had the highest revenue: West, East, or Central?"}],
    tools=[
        {"type": "code_execution_20260120", "name": "code_execution"},
        {
            "name": "query_database",
            "description": "Execute a SQL query against the sales database. Returns a list of rows as JSON objects.",
            "input_schema": {
                "type": "object",
                "properties": {
                    "sql": {"type": "string", "description": "SQL query to execute"}
                },
                "required": ["sql"],
            },
            "allowed_callers": ["code_execution_20260120"],
        },
    ],
)
```

With `claude-opus-5-6`, the code can then run several queries and aggregate them.